Before wiring size checks into a puzzle-hunt hint bot, its developer wants a small working test with a question, a reasoned reply and a follow-up. Claude's token counting endpoint accepts such a conversation. The assistant turn's `content` list holds a `thinking` block (Claude's reasoning, with fields `thinking` and `signature`) and a `text` block. In Python with Claude Opus 5.6:

```python
import anthropic

client = anthropic.Anthropic()

response = client.messages.count_tokens(
    model="claude-opus-5-6",
    thinking={"type": "adaptive"},
    messages=[
        {
            "role": "user",
            "content": "Are there an infinite number of prime numbers such that n mod 4 == 3?",
        },
        {
            "role": "assistant",
            "content": [
                {
                    "type": "thinking",
                    "thinking": "This is a nice number theory question. Let's think about it step by step...",
                    "signature": "EuYBCkQYAiJAgCs1le6/Pol5Z4/JMomVOouGrWdhYNsH3ukzUECbB6iWrSQtsQuRHJID6lWV...",
                },
                {
                    "type": "text",
                    "text": "Yes, there are infinitely many prime numbers p such that p mod 4 = 3...",
                },
            ],
        },
        {"role": "user", "content": "Can you write a formal proof?"},
    ],
)

print(response.json())
```

The output looks like `{ "input_tokens": 88 }`, an estimate. Thinking from previous assistant turns counts on models that keep all prior turns and is stripped, uncounted, on models that keep only the last turn. Thinking in the current assistant turn counts.